**Q: We already send metrics, traces and logs to Datadog. Am I right that Datadog Agent Observability runs in that same environment?**

Yes. The Claude Marketplace listing for Datadog Agent Observability states that "Everything runs in your Datadog environment, where your metrics, traces, logs, and other telemetry already live." Telemetry here means the data that systems emit about their own operation. For a team that already uses Datadog, the monitoring of its AI agents therefore takes place in the customer's own Datadog environment, the one that holds the rest of that operational data.